An astronomy-club app has a settings file with a line for where Claude calls get processed, and the developer is weighing two narrower options than "anywhere": one fixed AWS region, or any region in the United States.

Claude in Amazon Bedrock (the `bedrock-mantle` endpoint) has a mechanism for each. A regional endpoint resolves to the single AWS region that the developer specifies. It exists for data-residency requirements and carries a 10 percent pricing premium over a global endpoint, which routes across all available regions at no premium.

For the second option, the developer uses an inference profile, which routes across multiple regions within one geography. Four geographies have profiles: US, EU, JP, and AU. The US profile matches the club app's case.